**To give one of my wallets a sync start date on Polygon, I can just pass the 0x address straight into setPlatformSettings, right?**

No. In the TRES MCP GraphQL API, `setPlatformSettings` scopes to a wallet by internal account ID. The tres-settings-management skill of the TRES Finance plugin for Claude Code therefore tells Claude to resolve the address first with `internalAccount(identifier: "0x...")` and take the returned `id`. Claude then reads the current `minLastSyncedAt`, the sync start date, via `platformSettings(platform: POLYGON, internalAccountId: {id})`, shows the before and after values, and asks for approval. After approval it executes the following, where the date is only an example value and `{id}` is the resolved ID:

```
setPlatformSettings(platform: POLYGON, internalAccountId: {id}, minLastSyncedAt: "2025-01-01T00:00:00+00:00")
```